**What are the usual reasons that default OAuth discovery fails for a tunneled MCP connector in Claude Enterprise?**

There are two, and both come from how discovery works. Unless configured otherwise, Claude takes the OAuth URLs from a pair of metadata documents: `/.well-known/oauth-protected-resource` on the MCP server, and the metadata of the authorization server (your identity provider).

The first failure affects private authorization servers, which usually list internal hostnames in their metadata. The second affects public authorization servers with a source-IP allowlist that blocks Anthropic's outbound IP addresses. Either way, route the authorization server through the MCP tunnel and choose one method: Tunnel OAuth configuration, a connector setting that holds the URLs, or split metadata, where the documents list a tunnel hostname for Claude.